**Q: We have some customer testimonials and product shots sitting around. Would Descript's Claude plugin turn them into a short promo, and do we have to write the copy?**

Descript's plugin includes create-social-ad, which makes an ad or promo from your own footage, product shots, or testimonials. Its Claude marketplace listing gives the length as 15 to 60 seconds and names Reels, TikTok, Shorts, and LinkedIn as the destinations. On the copy question, create-social-ad writes the hook and the on-screen text itself and then cuts the ad. Your testimonials and product shots supply the material, while the writing of those two elements and the edit are handled by the plugin.